A product squad at a travel startup is a week from launch. The designer still has to write interface text and check that the screens are accessible, while the tech lead needs a checklist for the release and a write-up of last week's outage.

Cowork has a pre-built plugin for each of them, both announced by Anthropic on February 24, 2026. A plugin turns Claude into a specialized agent for a role or department. The Design plugin accelerates design workflows by generating critique frameworks, drafting UX copy, running accessibility audits, and structuring user research plans. The designer would use it for the copy and the audit. The Engineering plugin streamlines day-to-day engineering workflows such as writing standup summaries, coordinating incident response, building deploy checklists, and drafting postmortems, so the tech lead's checklist and outage write-up both fall within it.